**Troubleshooting: web fetch may be returning cached pages**

*Applies to:* the web fetch tool in the Claude API's beta Messages endpoint, `POST /v1/messages`.

**Symptom.** A user asks for the current contents of a live scoreboard and wants a fresh copy, but your tool definition offers no way to skip cached content. It looks like this:

```json
{"type": "web_fetch_20260209", "name": "web_fetch", "max_uses": 3}
```

**Cause.** The cache switch is a boolean called `use_cache`, and this version lacks it. The optional fields of `web_fetch_20260209` are `allowed_callers`, `allowed_domains`, `blocked_domains`, `cache_control`, `citations`, `defer_loading`, `max_content_tokens`, `max_uses`, `strict` and `url_sources`. Neither `use_cache` nor `response_inclusion` is among them.

**Fix.** Change the version. All four fetch versions (`web_fetch_20250910`, `web_fetch_20260209`, `web_fetch_20260309` and `web_fetch_20260318`) keep `name: "web_fetch"`, so the name stays and the `type` changes. Two of them accept `use_cache`: `web_fetch_20260309`, which is the version with the parameter for bypassing cached content, and `web_fetch_20260318`.

```json
{
  "type": "web_fetch_20260309",
  "name": "web_fetch",
  "max_uses": 3,
  "use_cache": false
}
```

With `use_cache` set to `false`, the tool skips the cache and retrieves fresh content.

**Caution.** Do not make `false` a standing setting for every request. It is meant for two situations only: the user has explicitly asked for fresh content, or the page being fetched changes rapidly. The scoreboard case meets both. A request to summarize a long-published article, with no request for freshness, meets neither.